**`stop_reason` of `"refusal"` and missing structured output**

`stop_reason` on a Claude Agent SDK result message lets code detect a request that Claude declined: the value to check for is `"refusal"`. This check is useful when a result has `subtype: "success"` but `structured_output` is `None` in Python or `undefined` in TypeScript, because a declined request is one cause of that outcome. It isn't the only cause, since a schema that no output can satisfy has the same effect. Either way, the result should be treated as a failure.